**So when someone closes the meeting screen in my Android app, leaving the Zoom meeting isn't the whole cleanup job, right? And is there anything to watch when we push updates?**

Right, there is more to it. The cleanup and upgrade check in the Meeting SDK Android preflight runbook, part of the partner-built Zoom plugin for Claude in anthropics/knowledge-work-plugins, says to leave the meeting and also release SDK resources cleanly. Listeners and subscriptions should be removed during component or app teardown. On the upgrade side, the runbook says to re-check the quarterly version enforcement windows before release updates.